**The `group_type` query parameter**

`group_type` is an optional query parameter of the Claude API endpoint `GET /v1/organizations/rate_limits`. It filters the returned entries by the type of their rate-limit group, a group being a model family or an API-surface category. Six values are accepted: `batch`, `files`, `model_group`, `skills`, `token_count` and `web_search`.

```bash
curl "https://api.anthropic.com/v1/organizations/rate_limits?group_type=batch" \
    -H 'anthropic-version: 2026-10-21' \
    -H "Authorization: Bearer $ANTHROPIC_API_KEY"
```